**HubSpot integration for Claude: which tools touch the CRM records?**

Five tools in the HubSpot integration's list on the Claude marketplace concern CRM records and their owners: `get_crm_objects`, `manage_crm_objects`, `search_crm_objects`, `query_crm_data` and `search_owners`. Three of them share the `crm_objects` suffix with get, manage and search prefixes. `query_crm_data` and `search_owners` complete the group. The integration as a whole is described as letting users search and update HubSpot contacts, companies, deals, tickets, campaigns and more without leaving Claude, and these five appear first in its tool list.